At a small fabrication plant, the office manager opens the combined data workbook during a quality scare and notices there is no stock sheet at all. Someone suggests this means none of the suspect parts are in the building.

Anthropic's Claude for Manufacturing plugin says otherwise in its `ncr-writeup` skill, which writes nonconformance reports (NCRs). If the workbook's `inventory` tab is absent, the skill tells Claude not to treat that as zero on hand. Claude is to ask location by location, or read the ERP (Oracle NetSuite or Infor M3) or an inventory export, and record each answer as unverified until it is confirmed. This follows the missing behavior set out in `shared/contracts/consolidated-dataset.md`. If the office manager says the warehouse holds a few boxes, that answer goes into the report marked unverified until someone confirms it.